The `env` object in a stdio Model Context Protocol (MCP) server entry passes credentials to the server in a Claude Code plugin. It sits beside `command` and `args`, as in this example from the plugin-dev toolkit's mcp-integration authentication reference:

```json
{
  "database": {
    "command": "python",
    "args": ["-m", "mcp_server_db"],
    "env": {
      "DATABASE_URL": "${DATABASE_URL}",
      "DB_USER": "${DB_USER}",
      "DB_PASSWORD": "${DB_PASSWORD}"
    }
  }
}
```

The user sets those variables in their shell.